'The chain and the missing statement' is the exact heading of a summary part that the judge in the math-proof plugin's siege skill rewrites every round from ESC_ROUND on, unless a complete proof or refutation is in hand. Its four labeled parts are Chain, Missing statement, Why it should hold, and Tried so far. The Chain derives the goal, or its negation, step by step from PROVED results cited by ledger number plus exactly one unproved statement. If the material does not yet reduce to one, the judge takes the strongest intermediate claim needed next and says what would remain after it.